Quitting or restarting Claude Desktop on 3P removes an incognito chat kept on the user's computer, and a crash only delays the removal until the same user next starts the app. A chat left unused goes after 30 days, unless `chatSessionRetentionDays` is set, in which case that value applies. Deletion of existing incognito chats continues even after an administrator blocks new ones, which is done by turning off the managed-configuration key `incognitoChatsEnabled`.